One answer written by Claude 3 Haiku got the first of two expected methods right but substituted something else for the second, and it was graded incorrect. Another named both expected resources, added a third point that the reference did not verify, and was graded correct because the addition contradicted nothing. A missing or swapped key point failed, while a harmless extra passed once the core content was present. Claude 3.5 Sonnet gave both verdicts as the LLM judge in the recorded end-to-end evaluation of the Claude Cookbook RAG (retrieval augmented generation) guide, published July 2, 2024.